**Can my old "please continue" helper stay if I turn on Resumable Messages?**

*Before we try the Resumable Messages beta on the Claude Messages API: our helper stitches truncated replies together by resending the text so far with "Please continue from where you left off." I assume it works unchanged?*

Don't count on it. Resumable Messages, which are in beta, let one turn span several requests, and they change what a truncated response holds. When a request enables them, `content` leaves out the incomplete block. Your helper builds its full answer from the text in `content` whenever `stop_reason` is `max_tokens`, so it can lose text.

For requests that enable the beta, resume the turn with the Resumable Messages procedure instead. The manual pattern still suits requests that don't enable it.